To set up the Zoom Video SDK on Windows, an app calls `initialize(params)`, and to exit a session it calls `leaveSession(end)`; both report a `ZoomVideoSDKErrors` value. Joining with `joinSession(context)` yields an `IZoomVideoSDKSession*`, the same type that `getSessionInfo()` returns. Registering a delegate through `addListener(delegate)` returns void, while `isInSession()` answers with a bool. The Zoom plugin's guide in Anthropic's knowledge-work-plugins repository groups all six as Level 1 "Session & Lifecycle" methods on the root object, `IZoomVideoSDK`.